**`tunnel_domain`: set versus empty**

`tunnel_domain` names the base domain assigned to a tunnel, and its value changes how the proxy in MCP tunnels on Claude Platform (research preview) reads `routes`, the map from hostnames to upstream URLs. With a value present, route lookup removes that suffix from the incoming hostname, which lets a key be a bare subdomain. With the field empty, each key has to be an exact full hostname. Bare keys make the field required.

```yaml
tunnel_domain: <tunnel-domain>
routes:
  wiki: http://10.0.0.12:8080
```